**Q: I pulled down an eligibility list file from the Claude API and got a successful response. I assume that means my copy is fine and I can use it as is?**

Verify it first. After you call the Claude API's Download Eligibility List endpoint (`GET /v1/user_profiles/eligibility_lists/{eligibility_list_id}/content`), check two things against the version you downloaded. Compare the length of your copy with the version's `file.size_bytes`, and compare the SHA-256 hash of your copy with the version's `file.sha256`.

If either value differs, download the file again. A match on only one of the two is not enough. The endpoint is in beta, requiring `platform-efs-attestation-2026-11-05` in the `anthropic-beta` header, and only platforms that Anthropic has approved for it can call it.